`message.uuid`, `request_id` and `tool_use_id` are the keys that join Claude Code's OpenTelemetry events to the session transcript. `message.uuid` is on `user_prompt`, `assistant_response` and `api_response_body`. `request_id` is on the API events and is persisted as `requestId` on the transcript's assistant entries. `tool_use_id` is on `tool_result` and `tool_decision` events, on `assistant_response` events for messages sent with a tool, and on `safety_event` events except those for the end of a turn. The transcript entry format is internal to Claude Code and changes between versions, so a pipeline built on these joins can break on any release.